`agent.tool_use` is a typical type string for a persisted event in Claude Managed Agents (beta): the domain `agent`, a dot, and the action `tool_use`, following the pattern `{domain}.{action}`. Event deltas, which exist only on the stream, are the exception to that pattern. Webhook event types form a separate list, and some names differ from the stream's, as in this pair:

```
stream:  session.status_idle
webhook: session.status_idled
```